**Q: I enabled Remote Control auto-start in my repo's `.claude/settings.json` so the whole team would get it, but it doesn't start. Wrong file? Should it be `settings.local.json`?**

Neither file works for that. Claude Code 2.1.222, released August 4, 2026, changed Remote Control auto-start so that repo-local settings can no longer turn it on, and both `.claude/settings.json` and `.claude/settings.local.json` count as repo-local. The restriction runs in one direction only: those two files can still turn auto-start off. To enable it, use `/config` and set it at user scope. For your team, that means each person who wants Remote Control to start automatically turns it on in their own user-scope configuration.